Grace, a site reliability engineer at a publisher, finds that her proxy refuses every token Claude sends. Her code compares the token's intended recipient to the string `https://Gateway.Example.com` with an equals sign.

Two details of Claude Tag gateway tokens explain it. A gateway is the service you run between Claude and your internal systems, and the token's audience is its address as the console stores it, with the host converted to lowercase: `https://gateway.example.com`. Also, the `aud` claim is a JSON array holding one element, not a plain string. Grace should pass the lowercase address to her JSON Web Token (JWT) library's audience option and drop the manual comparison.

While there, she sets up expiry handling. Tokens expire 10 minutes after they're issued, and the gateway checks `exp` with a clock-skew allowance of up to 60 seconds.